While sizing a new approval service, a developer at a sports broadcaster needs to know which moments will trigger a call to it, and whether the basic check of staff questions needs a switch turned on first.

Inference hooks, available to Claude Enterprise organizations, call the organization's AI security server (its HTTPS service that returns allow or deny verdicts) on three hook events: `prompt`, `tool_call` and `file`. The basic check is `prompt`. It fires once for each governed inference request, before inference starts, and it needs the **Check prompts and tool calls** setting, which is on by default. The other two events have their own settings. `tool_call` needs **Validate tool calls** in addition to **Check prompts and tool calls**, and `file`, part of the beta file checks, needs **Check files**.